**How MCP tools are named in Claude Code plugins**

MCP, the Model Context Protocol, lets a Claude Code plugin connect to a server that supplies tools. The plugin-dev toolkit in the GitHub repository anthropics/claude-plugins-official covers this in its mcp-integration skill. The skill's tool-usage reference states that once an MCP server is configured, its tools become available under a fixed name format, and the plugin's commands and agents can use them just like built-in Claude Code tools:

```
mcp__plugin_<plugin-name>_<server-name>__<tool-name>
```

The underscores carry meaning. One underscore joins the plugin name to the server name, and two underscores come before the tool name. In `mcp__plugin_asana_asana__asana_create_task`, the plugin is Asana, its server is also called `asana`, and the tool is `asana_create_task`. In `mcp__plugin_myplug_database__query`, an example custom plugin called `myplug` has a server called `database` that provides a tool called `query`.

A developer does not have to assemble these names by hand. Running `/mcp` in Claude Code lists every available MCP server, the tools each one provides, their schemas and descriptions, and the full tool names to use in configuration.

A schema is the definition of a tool's parameters, and every MCP tool has one. The reference's example is JSON with a `name`, a `description` and an `inputSchema` object:

```json
{
  "name": "asana_create_task",
  "description": "Create a new Asana task",
  "inputSchema": {
    "type": "object",
    "properties": {
      "name": {
        "type": "string",
        "description": "Task title"
      },
      "notes": {
        "type": "string",
        "description": "Task description"
      },
      "workspace": {
        "type": "string",
        "description": "Workspace GID"
      }
    },
    "required": ["name", "workspace"]
  }
}
```

Each entry under `properties` has a `type` and a `description`. The `required` array names the mandatory parameters, which here are `name` and `workspace`.